**`StdioServerParameters` in the Python MCP SDK**

`StdioServerParameters` describes the command that starts a Model Context Protocol (MCP) server, split into `command` and `args`. When `Client` receives one, it launches that command itself. In the Python client tutorial (SDK 2.4.0 or higher), `server_command` is a list of strings holding the command and its arguments, and `self.exit_stack` is an `AsyncExitStack`:

```python
server_params = StdioServerParameters(command=server_command[0], args=server_command[1:])

self.client = await self.exit_stack.enter_async_context(
    Client(
        server_params,
        mode="auto",
        client_info=Implementation(name="mcp-client-python", version="1.0.0"),
    )
)
```